Suppose a colleague reads a weekly digest made by Claude and wants something in it changed. The person who created the digest can pass that request to Claude and ask for an update to the artifact, which is the interactive publication Claude produced. Getting the digest to the colleague in the first place takes a shared artifact link, and anyone invited this way must have a Claude account.